A grant-writing assistant worked until its developer upgraded the main model to Claude Opus 5.5 and left Claude Sonnet 5 as the model it asks for planning help. Requests now fail with `400 invalid_request_error`.

The assistant uses the Claude API's advisor tool (beta). The top-level `model` is the executor, which generates most tokens, and the tool's `model` is the advisor, consulted for planning. The advisor must be at least as capable as the executor, and an invalid pairing returns that 400 error. `claude-sonnet-5` is not a valid advisor for a `claude-opus-5-5` executor.

Valid advisors for that executor include `claude-opus-5-5` itself, `claude-opus-5-6` and `claude-fable-5-2`. This request excerpt fixes the pairing:

```json
{
  "model": "claude-opus-5-5",
  "tools": [
    {"type": "advisor_20260301", "name": "advisor", "model": "claude-opus-5-5"}
  ]
}
```